**Already finished the Vertex setup in Claude Code. How do I switch project or region now?**

Use the `/setup-vertex` command inside Claude Code. It reopens the Google Vertex AI wizard, the one that connects Claude Code to Google Cloud's Agent Platform (Google managed), and from there you can change four things: model pins, the Google Cloud project, the region, and your credentials. If you do move to another region, verify that your models are available in it, because some Claude models are offered only on `global` or multi-region locations. Afterwards, `/status` displays the project ID, region and resolved model so you can confirm the change.